The Legal Productivity Plugin, published in Anthropic's knowledge-work-plugins repository for in-house legal teams, organizes its connectors into nine categories. Each has a placeholder that the plugin's files use for whichever tool the user connects: calendar is `~~calendar`, chat is `~~chat`, cloud storage is `~~cloud storage`, CLM is `~~CLM`, CRM is `~~CRM`, email is `~~email`, e-signature is `~~e-signature`, office suite is `~~office suite`, and project tracker is `~~project tracker`.